Handwriting and poor-quality scans are singled out in a Claude marketplace listing as material that general-purpose models do not fully cover. The listing argues that documents containing them need specialized document processing that goes beyond what those models offer. It names this as one of the situations in which LlamaParse, the service that the plugin connects to Claude, is especially helpful.